The price-comparison agent at a camping-gear retailer downloads supplier feeds with shell commands. Its maintainer wants to limit where those commands can connect and isn't sure whether to edit a Claude setting or ask the network team.

The answer in Claude Managed Agents (beta) follows from the environment type, meaning where the agent's tools and code run. In a cloud environment, Anthropic hosts the sandbox, and network reach is governed by network rules that the maintainer sets on the environment itself. In a self-hosted sandbox, a worker program on the retailer's machines executes the commands, and reach is whatever the retailer's own network policy allows.

For a cloud environment, then, the maintainer edits the environment's rules. For a self-hosted sandbox, the network team is the right call, because operating the network limits of the worker hosts is the retailer's job.